Hand Claude some tools through the Claude API, state a goal, and leave Claude to work out how to get there using those tools: the result is an agent. It is one of two strategies for user tasks that a single request can't complete. The other strategy, the workflow, differs in that its calls to Claude follow steps that were determined ahead of time.